Complex apps with many components benefit when Claude plans their architecture first and builds afterward. Two optional controls in Claude support that planning. One is a thinking toggle, which applies only if your model offers it and which you turn on. The other is found in the model menu, where you raise the effort level. Use either one when requesting a multi-component interactive tool.